**Why Claude Code shows `Unlimited` with no spend amount**

A Pro, Max, or Ultra subscriber who has usage credits on but hasn't set a monthly spend limit sees the word `Unlimited` in Claude Code and no amount beside it. Once a monthly limit is set, the same line displays the current month's spend against that limit. The line in question is the usage-credits row of `/usage`, present only while usage credits are on.